When work in the Claude Managed Agents beta is finished, two resources remain to be put away: the session and the environment that it ran in. Let the session reach the idle state first. After that, pass each ID, along with the beta value `managed-agents-2026-04-01`, to the Python SDK's two `archive` methods, `client.beta.sessions.archive` and then `client.beta.environments.archive`.

```python
BETAS = ["managed-agents-2026-04-01"]

# session and env were created earlier; the session is now idle
client.beta.sessions.archive(session.id, betas=BETAS)
client.beta.environments.archive(env.id, betas=BETAS)
print("archived")
```